The postmortem-report skill, used in the "Ship Your First Managed Agent" workshop in anthropics/cwc-workshops, ends with an instruction on how the agent replies once the postmortem PDF exists. The agent tells the user the file name, taking one or two sentences to do so. The skill adds a prohibition: "Do not paste the report into the chat."